Someone looking for program grants in the Claude Console may find no page for them at all. Grants appear only once Anthropic has issued one to the organization, and only organization Admins can view or manage them, so lacking either a grant or the Admin role explains the gap. Reaching out to the Anthropic account team or to the organization's admin is the way to resolve a missing Grants page.